**Searching for a diagram that was never filed**

During a long study session on Claude's desktop app, a nursing student named Kwame got a helpful diagram of blood flow through the heart. He moved on to other topics and assumed a separate copy had been stored for him somewhere.

No separate copy is made. The diagram is a custom visual, which Claude builds inline as part of its response, and custom visuals are ephemeral by default. They aren't saved automatically, and they aren't saved separately when the conversation moves on. They are closer to a whiteboard sketch than to a finished file.

When Kwame wants a diagram for revision, he has to keep it deliberately, with Copy as image, Download or Save as artifact. Custom visuals are in beta and available to all Claude users on web and desktop, in chat and Cowork.